**Our lockfile has a Claude SDK build from July 2026. Someone on the team wants to upgrade "for tool safety." Is that a real concern?**

It is, if you use the tool runner, the beta SDK helper that executes tools when Claude calls them. In rare cases a response doesn't match its schema, and models later than Claude 5.5 can end that turn with the stop reason `schema_enforcement_failed`. Normally the runner leaves that turn's tool calls unexecuted. SDK versions released before August 26, 2026 can execute them anyway, including a call that Claude never finished. A July 2026 build falls before that cutoff, so move to the latest version of your SDK. Upgrading closes this one path only; options such as `run_tools_eagerly` in Python (`runToolsEagerly` in TypeScript) can still run a call from a failed turn.